Sometimes a running Claude Sonnet 5.6 conversation has to change its system prompt, its tools, or an earlier message. The Claude API verifies that everything ahead of each thinking block you send back is unchanged, so by default such an edit gets a "bound to a different conversation" 400 error. To continue anyway, include this configuration in each Messages API request for the rest of that conversation:

```json
"thinking": {
  "type": "adaptive",
  "block_binding": { "prefix_mismatch_behavior": "drop_block" }
}
```

The setting is in beta and needs the header `thinking-binding-controls-2026-08-01`.